# Design note: document mentions built on MCP resources

**Goal.** A chat application lets users refer to a document by name. It should suggest matching documents and place the chosen document's content into the prompt automatically.

**Approach.** The documents sit behind a Model Context Protocol (MCP) server written with the MCP Python SDK, and they are exposed as resources: read-only endpoints identified by URIs. Autocomplete data and file contents are both typical uses of resources, along with database records and configuration data. The deciding benefit is that the client can fetch the data proactively, without relying on tools or complex interactions.

**Autocomplete list.** One resource returns every document ID. In this code, `mcp` is the server object and `docs` is the dictionary of documents.

```python
@mcp.resource(
    "docs://documents",
    mime_type="application/json"
)
def list_docs() -> list[str]:
    return list(docs.keys())
```

**Request flow.**

1. The client sends a `ReadResourceRequest` with the URI `docs://documents`, and the server responds with the IDs.
2. The user picks a document from the suggestions.
3. The client sends another `ReadResourceRequest`, this time to a second resource, `docs://documents/{doc_id}`, with the chosen ID filled in.
4. The server responds with the document, and the client injects it into the prompt.

**Data types.** A resource may return data of any type, from strings and JSON to binary files, and its `mime_type` gives the client a hint about which kind to expect. The ID list is marked `application/json`, and the resource that returns a document's text is marked `text/plain`.